A token obtained by terminal login to a self-hosted Claude Managed Agents server has to carry an `aud` claim that matches a value in the issuer entry's `audiences` list, such as `api://cma-server`. The administrator works out which scopes the identity provider requires in order to issue a token for that audience. Those scopes go into the same issuer entry in the settings file, under `login_scopes`:

```yaml
audiences: [api://cma-server]
login_scopes: [openid, cma-server.access]
```